To preview a change, a developer may want a separate place to run it. Pull requests, staging and experiments are the three uses named for such isolated environments by one cloud provider in the Claude Marketplace, which also says every environment comes with variables of its own. The provider describing this preview capability in its listing is Railway.